`instructions` (`Instructions` in the C# and Go SDKs) is an optional field on a Claude Managed Agents dream, the research preview job on the Claude API that rebuilds a memory store from past sessions. It applies throughout the dreaming pipeline, influencing what gets read closely, what is merged or dropped, and how the output store is structured. The field is meant for high-level synthesis guidance: focus areas, content to preserve unchanged, or output conventions to apply across the store.